A user of Mei's research assistant approves a workflow described in the catalog as summarizing papers. When its main file arrives, the description in the header says something different. The checksum passed, so Mei's code loaded it.

SEP-2640, the MCP Skills Extension proposal (created 2026-04-23, status Final), requires a second check. After fetching a `SKILL.md` for which it holds an entry from `skills/list` or `skills/get`, a host MUST parse the file's YAML frontmatter and compare it field-by-field against the entry's `frontmatter` object. This applies whether `resources` is an array, where the file is digest-verified, or `"dynamic"`, where it is unverifiable. Any discrepancy MUST be treated as a verification failure equivalent to a digest mismatch, and the skill MUST NOT be loaded. The comparison ensures that what a user approves from the listing is what the model actually receives.